Adaeze is an independent consultant who helps three clients adopt Claude. One is a retail chain on an Enterprise plan using Claude chat, one is a software startup building on Claude Platform, and one is a Public Sector organization on an Enterprise plan. Each has asked whether it can keep a reviewable record of what was said and shared.

The feature in question is the Compliance API, which carries activity feed events, chat data, and file content. It is generally available for Claude chat on Enterprise plans and for Claude Platform customers, so the retailer and the startup both qualify. The availability for Claude chat on Enterprise plans excludes Public Sector organizations, so Adaeze tells her third client not to plan around it. At the retailer, the Primary Owner is the person who enables it.